Filing a patent suit can cost an entity the patent licenses it received through Anthropic's claude-code-playground contributor agreement. The trigger is litigation, cross-claims and counterclaims included, that alleges a contribution or the product it went into (the "Work") amounts to direct or contributory patent infringement. The licenses that end are those granted to the suing entity under the agreement for that contribution or Work, and they end on the filing date. This rule closes Section 3, Grant of Patent License, of the Individual Contributor License Agreement v2.2.